The developer of a freight-quoting agent on `claude-fable-5-1` set `thinking.block_binding.prefix_mismatch_behavior` to `"drop_block"` so the Claude API would discard invalid thinking blocks. The resend still fails with "The block is bound to a different conversation".

A repeat of that error means the setting never got to the API. Read how the message ends. This sentence is added when a request has no beta header:

```text
That setting requires the `thinking-binding-controls-2026-08-01` value in the `anthropic-beta` header.
```

If it still appears although her code sends the header, the header was lost on the way, possibly removed by a proxy or library. A different error that ends with `block_binding: Extra inputs are not permitted` has two possible causes: the header is missing in the same way, or thinking is off. She should check what actually leaves her stack, and that the thinking `type` is `"adaptive"`.